**Q: Viceroy and Fastlike are both in the Fastly Agent Toolkit. Isn't Fastlike the one meant for Rust projects?**

No, Viceroy is the Rust one. Both tools run Fastly Compute applications locally, and the Fastly Agent Toolkit has a separate skill for each. Viceroy provides local WASM-based Compute execution and testing for Rust projects. Fastlike provides Go-based local Compute execution. For someone developing Fastly Compute apps in Rust, Fastly's listing in the Claude plugin marketplace gives the falco and viceroy skills as the example pair to install, and it suggests the prompt "Set up a local Viceroy dev server for this Compute app".